Halfway through a long week of report writing, a statistician finds that her access to Claude has paused. She suspects she has used up her share and wants to know when she can get back to work.

The **Usage** page in the Claude for Government web portal answers both questions. She opens a browser, goes to her agency's Claude for Government address followed by `/gateway`, signs in, and opens **Usage**. The page shows how much of her allowance she has used and when it resets.

If a limit fills, access pauses until that limit resets, so the reset time on the page tells her when she can continue. Checking the page before a heavy stretch of work shows how much is already used. Questions about the allowance itself go to her organization's owner.